**`spinnerTipsEnabled` and `spinnerTipsOverride` versus plugin suggestions**

`spinnerTipsEnabled` and `spinnerTipsOverride` are Claude Code settings that also affect plugin relevance suggestions, the prompts shown when a session matches a marketplace plugin's signals. When the user or project sets `spinnerTipsEnabled` to `false`, the plugin spinner tip and the session-start notification both stop appearing. A `spinnerTipsOverride` with `excludeDefault`, which replaces the built-in tips, has the same effect. Neither setting changes the pin that puts a matching plugin at the top of the `/plugin` Discover tab.